Two tool names, `context_research` and `context_get_urls`, make up the whole tool list on one Claude marketplace plugin page. They belong to Unblocked, found at claude.com/marketplace/plugins/unblocked. Unblocked is a plugin that says it gives coding agents organizational understanding drawn from code, messaging platforms, issue trackers, documentation, and product and production data.